Kenji's recipe app already lets users log in with OAuth, and he has put a remote MCP server in front of it. He is unsure how his authorization server will recognize Claude as the application asking for access.

For the OAuth authentication types, Claude needs a client identity at the authorization server. It can come from four places:

* Claude registers itself through Dynamic Client Registration, or DCR (`oauth_dcr`).
* Claude identifies itself with a Client ID Metadata Document, or CIMD (`oauth_cimd`).
* Anthropic holds a client that the developer creates and enters in the developer portal (`oauth_anthropic_creds`).
* Each customer enters their own client when connecting (`custom_connection`).

DCR and CIMD are supported by default, so Kenji first checks whether his server handles either one. Anthropic-held credentials can't be used with a URL pattern listing, and `custom_connection` requires contacting `mcp-review@anthropic.com`.